**Questions and answers: Claude profiles and usernames**

*When did Max subscribers get Claude profiles?*
Anthropic announced the change on December 15, 2026. Its changelog entry of that date said that Claude profiles and usernames now came with Max plans as well as Ultra, which let Max subscribers set up their own profile.

*What is a Claude profile?*
It is a user's own page for sharing artifacts, tied to a username that the user picks.

*Which plans include it?*
Max and Ultra both include profiles and usernames. The listed account type is Individual.

*Is the feature in beta on Max only?*
No. Claude profiles and usernames are in beta on Max plans and on Ultra plans alike.

*What does the address of a profile look like?*
A profile sits at a link like claude.ai/u/your-username, where the last part stands for the username of the person who owns the profile.

*Where does a subscriber begin?*
The starting point is the bottom left of claude.ai, where the subscriber's name or initials appear. Selecting the name or initials comes first, and selecting Create Claude profile comes second. A Max subscriber who wanted a profile after the December 15, 2026 announcement would begin with those two selections.